Some names that 0.x of the `anthropic` Python SDK exported are gone or carry a new name in 1.x, so an upgrade includes a pass over imports. A common word such as `Transport` may also belong to another library, and those uses are left as they are. From `anthropic._types`, the affected names include `ProxiesDict` and `AsyncTransport`. From `anthropic`, they include `Transport` and `ProxiesTypes`. The list also holds `READ_MAX_BYTES` and `BetaBase64PDFBlockParam`.

```bash
rg -n -F -e Transport -e ProxiesDict -e ProxiesTypes -e READ_MAX_BYTES -e BetaBase64PDFBlockParam
```